Dmitri generates spreadsheets from scripts, and last week he added a title row after the formulas were written, which left them pointing at the wrong cells. The dcf-model skill in Anthropic's anthropics/financial-services repository gives Claude an order of work for discounted cash flow models that avoids this. All headers and labels are written first. All section dividers and blank rows come next. Only then are formulas written, using the row positions that are now locked, and they are tested immediately after creation. The skill compares the order to construction: pouring the foundation and then building walls gives a stable structure, while the reverse makes the walls collapse. Its Excel version is that adding headers before formulas keeps the formulas stable, and adding headers afterward breaks them.